**My Claude Code skill has a `model` line in its frontmatter, but my company restricts models. What does it actually run on?**

The `availableModels` allowlist set by your administrators applies to the `model` frontmatter in both skills and commands. If the model your skill names stays blocked, Claude Code ignores that override and runs the skill on the session model. There's one exception: a skill or command that runs in a subagent follows the subagent rule, which puts it on a fallback model.

Administrators should know about a gap. A skill or command can still run on the account's Default model even when the list excludes that model. To prevent this, set `enforceAvailableModels` in addition to `availableModels`.